**Observability events (Claude Agent SDK)**

Observability events are extra messages that the Python and TypeScript Claude Agent SDKs both yield alongside the five core types (`SystemMessage`, `AssistantMessage`, `UserMessage`, `StreamEvent` and `ResultMessage`). Rate-limit status and task notifications are examples. They are not required to drive the agent loop, whose full lifecycle is covered by the core types. Each SDK's message types reference holds the complete list.